**`ant`: which release to install before using Google Cloud**

`ant` is Anthropic's command-line tool, and its version matters when it targets Claude Models on Google Cloud (Anthropic managed), the Anthropic-operated Claude API reached through a Google Cloud project. Install the latest release, which means 1.43.0 or later. The `ant apply` command carries its own version requirement, so anyone who uses it should check that separately. Releases before 1.39.0 ignore the Google Cloud project, workspace and location settings, and they may send requests to the Claude API.